**Q: Why would the later requests in a long resumed turn cost more than the early ones, beyond simply having more tokens?**

With Resumable Messages (beta, header `resumption-2026-10-08`), each request that resumes a Claude turn carries the earlier output the model sees as input, so the prompt grows. That growth can change billing in two ways.

First, on some models the earlier output can trigger long context pricing, even if your original prompt was too small to do so. Check whether your model is one of them.

Second, if you use prompt caching, the added output can leave the last cache write outside the lookback window, the range that caching checks for an earlier write. The result is another cache write, which you pay for.